A retail analyst wants to stage some rows in a scratch table, update them, and read them back, all inside a transaction. She plans to send each step to Snowflake as its own HTTP request.

That plan will not work. The Snowflake SQL API v2 reference in the snowflake-api skill of Anthropic's claude-tag-plugins repository says that `BEGIN` / `COMMIT` / `ROLLBACK`, `USE`, `ALTER SESSION`, session-variable assignment, and temporary table or stage creation are supported only inside a multi-statement request. That is one request whose `statement` holds several `;`-separated statements, with `MULTI_STATEMENT_COUNT` set in `parameters` to their count or to `"0"` for any number.

Such a request can mix DDL, DML and SELECT, and a temp table created in statement 1 is visible in statement 2. She therefore puts the whole sequence into one request.